**Send, notify, report back: a pattern from the email-agent demo**

An action that mails someone does three jobs in the email-agent demo (`claude-agent-sdk-demos` repository). The mail goes out through the `context` object passed to the TypeScript handler, which is then used to confirm success, and finally a structured result is returned. With `to`, `subject`, `body` and `message` standing for strings built earlier, the shape is:

```typescript
const result = await context.sendEmail({ to, subject, body });
context.notify(message, { type: "success", priority: "normal" });
return { success: true, message, data: { messageId: result.messageId, invoiceNumber } };
```

This sequence comes from the handler of the ACME Corp payment reminder template, `send_payment_reminder_acme`.